Two questions decide how a Claude API agent should make its tool calls. Does the model have to see each result in order to pick its next step? If so, keep the normal tool loop, where the model is sampled after every round. Does the job involve just a few calls returning little data? The normal loop suits that too, since starting a container and writing a script is a fixed cost. Jobs with many calls or large results, such as totaling payouts across many pages, benefit from one model-written script in a code execution container, known as programmatic tool calling.